**Four mistaken beliefs about removing things in Claude Managed Agents (Ruby SDK)**

In the beta Managed Agents API, sessions reference an environment and can have resources, such as files, attached to them. Each object has its own removal call, and several plausible assumptions about those calls are wrong.

**"Any environment can be deleted."** `client.beta.environments.delete(environment.id)` is allowed only if no sessions reference the environment. Sessions have a separate call, `client.beta.sessions.delete(session.id)`.

**"Archiving ends the sessions in an environment."** Existing sessions continue after `client.beta.environments.archive(environment.id)`. The environment becomes read-only. That makes archive the available choice while sessions still reference the environment, a state in which delete is ruled out.

**"Detaching a file means passing the file's ID."** The detach call wants the ID of the resource, which `resources.add` returns and which looks like `"sesrsc_01ABC..."`.

**"All resource methods start with the session ID."** That holds for `add` and `list`. For `delete`, the resource ID is positional and the session ID moves to the `session_id:` keyword.

```ruby
resource = client.beta.sessions.resources.add(session.id, type: "file", file_id: file.id)
client.beta.sessions.resources.list(session.id)
client.beta.sessions.resources.delete(resource.id, session_id: session.id)
```

Before archiving or deleting an environment, confirm that the target is the intended one. The namespace that removes environments also reads them: call `list` with no arguments, or give `retrieve` the same environment ID that `archive` and `delete` take.

```ruby
environments = client.beta.environments.list
env = client.beta.environments.retrieve(environment.id)
```